**Shared incident response with Claude Tag**

Claude Tag (public beta, currently available in Slack) puts Claude in a team's channel as a member, and it keeps the conversation and institutional knowledge in that channel. Anyone there can guide and action the incident response. Any team member can test hypotheses, explore new options and investigate in real time, and the channel history adds to the auditability of the response.